Twenty-four tools share the prefix `clickup_` on one Claude marketplace listing, running from `clickup_search` at the top to `clickup_add_tag_to_task` at the bottom. Their subjects are time tracking, lists, folders, tags, tasks handled singly or in bulk, comments, file attachments, search and the workspace hierarchy. They belong to the ClickUp connector for Claude, which connects AI agents to a ClickUp project management workspace.